The MCP connector, when used through Claude's Messages API, takes its configuration from the request body each time. This beta feature calls remote Model Context Protocol (MCP) servers, and every call includes both `mcp_servers` and a matching `mcp_toolset` in `tools`:

```json
{
  "mcp_servers": [
    {
      "type": "url",
      "url": "https://mcp.example.com/sse",
      "name": "example-mcp",
      "authorization_token": "YOUR_TOKEN"
    }
  ],
  "tools": [
    {"type": "mcp_toolset", "mcp_server_name": "example-mcp"}
  ]
}
```

When the server uses OAuth, obtaining the access token and refreshing it are tasks for your code, which then places the token in `authorization_token`.